The `vendor-ai-review` skill in Anthropic's claude-for-legal repository supplies a template redline for vendor AI contracts that lack flow-down language, meaning nothing binds the vendor's own providers to its commitments:

> "Add to §[X]: Provider shall ensure that any third-party model providers, infrastructure providers, or subprocessors used in delivering the Services are bound by obligations with respect to [Customer Data / AI training / data retention / confidentiality] no less protective than those set forth in this Agreement, and shall be responsible for any breach of this Agreement caused by such third parties."